**Anthropic's five tactics apply beyond politics**

Anthropic's tactics for seeing all sides of an issue with AI such as Claude are helpful far beyond political conversation. There are five: push back on a one-sided response, ask for a more nuanced and balanced approach, say that you want an honest discussion, have the AI gather evidence and examine the links yourself, and ask the same questions from different angles. Anthropic adds that a discerning eye is a good idea in all conversations with AI.